**How to create a Managed Agents agent and start its first session in Ruby**

Claude Managed Agents separates two objects. The agent is a reusable, versioned configuration holding a model, a system prompt and tools. The session is a run of that agent inside an environment. In the Ruby SDK both live under `client.beta`, and the agent has to exist first. The code below assumes `environment` was returned earlier by `client.beta.environments.create`.

```ruby
require "anthropic"
client = Anthropic::Client.new

agent = client.beta.agents.create(
  name: "Coding Assistant",
  model: :"claude-opus-5-6",
  system_: "You are a helpful coding assistant.",
  tools: [
    {
      type: "agent_toolset_20260401",
      default_config: {permission_policy: {type: "auto"}},
      configs: [
        {name: "web_fetch", enabled: false},
        {name: "web_search", enabled: false}
      ]
    }
  ]
)

session = client.beta.sessions.create(
  agent: {type: "agent", id: agent.id, version: agent.version},
  environment_id: environment.id,
  async_tools: {type: "enabled"},
  title: "Quickstart session"
)
puts "Session ID: #{session.id}"
```

Two Ruby details matter in the first call: the model appears as a Symbol, and the system prompt keyword ends in an underscore, `system_:`. The single `tools` entry attaches the agent toolset. Its `default_config` carries the defaults for the toolset, while `configs` addresses individual tools by `name`.

The second call points at the agent through the `id` and `version` that creation returned. Once you have `session.id`, you can open the trace at `https://platform.claude.com/workspaces/default/agents/sessions/` followed by that ID. If your API key belongs to a workspace other than Default, put that workspace's ID where `default` stands in the path.